A change-request form at a customer-survey company has a required box labeled "Rollback plan." The change is connecting a Google Cloud project to the company's Anthropic organization, so that customers' programs take effect on Claude requests. Anthropic previously granted that project some access of its own.

No self-service rollback exists. Once an AWS account or Google Cloud project is linked in Anthropic's Verification Portal, the platform can't unlink it itself. Linking can also end access that Anthropic already gave the account or project, such as a data retention exemption.

Because this project already has access of its own, the engineer should ask the company's Anthropic account team before linking it. The form's rollback box should state plainly that the company can't reverse the link on its own.